The manager of a small auto repair shop wants to open his note to a lapsed customer with a discount on brake service.

The outreach-composer skill in Anthropic's Small Business plugin says the first message to a quiet customer must not sell. A customer who went quiet often did so for a reason, and a pitch confirms they were right to. The skill's instruction is "Ask what happened, and mean it."

Suppose the customer writes back that the last repair was done badly. When the answer is a complaint, the skill stops the re-engagement sequence, so the remaining messages are not sent, and it hands the matter to one of two other skills, `review-reputation` or `ticket-deflector`. Its reason is that continuing to sell over a complaint is how a quiet customer becomes a public review.